**Q: What directory layout and environment values does an extra Docker Compose host need to join an existing MCP tunnel?**

On a host added to a Claude Enterprise MCP tunnel, create a deployment directory with a `config` subfolder, a `.env` file, and a `data` directory. The `.env` file holds four values, and you take them from the `.env` of the first host (the one set up first): the tunnel ID, the tunnel domain, and two image references pinned by digest.

```bash
mkdir -p mcp-tunnel/config && cd mcp-tunnel
cat > .env <<'EOF'
TUNNEL_ID=tnl_01...
TUNNEL_DOMAIN=abc123.tunnel.anthropic.com
PROXY_IMAGE=us-docker.pkg.dev/anthropic-public-registry/images/tunnel-gateway@<gateway-digest>
TUNNEL_CLIENT_IMAGE=us-docker.pkg.dev/anthropic-public-registry/images/tunnel-client@<client-digest>
EOF
sudo install -d -m 0700 -o 65532 -g 65532 data
```

`PROXY_IMAGE` points to `tunnel-gateway`, and `TUNNEL_CLIENT_IMAGE` points to `tunnel-client`. The last command creates `data` with mode `0700` and with owner and group `65532`.